For a real-estate listing assistant, a developer is tempted to switch on every browsing ability Claude could have, just in case. The assistant's actual job is filling in listing forms and attaching photos.

Claude's browser use tool (`browser_toolset_20260801`) leaves four operations, called optional members, off by default, for two reasons. `javascript_exec` and `file_upload` widen what a manipulated page could make Claude do. `read_console` and `read_network` are off because not every browser automation stack can supply those logs, and because they widen the page-controlled content that reaches Claude.

Each should be enabled only when the executor (the application code running the calls) implements it and the task needs it. Attaching photos needs just one:

```json
{
  "type": "browser_toolset_20260801",
  "configs": {
    "file_upload": { "enabled": true }
  }
}
```

The listing assistant leaves the other three at their defaults.